Two questions settle the web search class for a Java program that calls Claude. First, is the model older than Claude 4.6? Second, does the request run on Vertex or on a Foundry deployment hosted on Azure? A yes to either question points to `WebSearchTool20250305`. Otherwise, with Claude 4.6 or a later model (Fable and Mythos count among them), the Anthropic Java SDK offers the non-beta variant that has dynamic filtering, `WebSearchTool20260318`.